To see whether a community legal skill was disabled through the hub, the file to read is the install log:

```
~/.claude/plugins/config/claude-for-legal/legal-builder-hub/install-log.yaml
```

Each disable action gets written there. The entry comes from `/disable`, the command that switches off a hub-installed community skill without removing its files. It is part of legal-builder-hub, the plugin for discovering and installing community skills in the claude-for-legal repository that Anthropic publishes on GitHub.